Narrowing a Claude Tag lookup from a whole Slack workspace to a single channel has two possible results: `data` contains only that channel, or it contains nothing because the channel has not been set up. The filter expects the identifier that Slack gave the channel, the value found in `slack.channel_id`, rather than the `slch_` value in the channel object's `id`. Anthropic's public beta Terraform provider offers it as the optional `slack_channel_id` within `find_one_by` on `anthropic_beta_claude_tag_slack_channel`.

```hcl
find_one_by = {
  slack_workspace_id = "T0123ABCD" # required
  slack_channel_id   = "C0456EFGH" # optional
}
```